# Decision guide: which schedule fits a Claude Code Desktop task?

Local scheduled tasks in the Claude Code Desktop app (Claude Desktop 1.1.5368 or later) start a Claude session on your computer automatically. Match your need to one of these choices.

| You need | Choose |
| :- | :- |
| A run every hour | **Hourly** |
| One run a day, at a local time | **Daily** |
| A daily run, but none on Saturday or Sunday | **Weekdays** |
| One chosen day and time per week | **Weekly**, which shows a time picker and a day picker |
| A saved prompt to fire on demand | **Manual**: it has no schedule and starts only from **Run now** |
| A pattern the presets miss, at most hourly | **Custom**, with a cron expression |
| Runs closer together than an hour, or one future run | Ask Claude in a local Desktop session |
| Runs while the computer is off, or started by an API call or GitHub event | A cloud scheduled task, not a local one |

**Manual** and **Custom** appear in a task's **Edit** form and in the full-page creation form.

**Before choosing Custom.** The expression is read in your local time, so this one means 9:00 AM every day:

```
0 9 * * *
```

Names of weekdays and months are refused, so use numbers, and write Sunday as `0` rather than `7`. Anything that fires more often than once per hour is rejected by the form.

**Before giving up on a short interval.** That hourly floor binds the form, not Claude. Typing "run the test suite every 30 minutes" in a local Desktop session has Claude set the schedule for you. A single run works the same way: "next Monday at 9am, summarize the pull requests merged since Friday."